**Token cost of the Agent Skills catalog**

The Agent Skills catalog, the list of skill names and descriptions that an agent gives its model at session start, grows by roughly 50-100 tokens for each skill it includes. At that rate it stays compact even when dozens of skills are installed. The catalog is only the first tier of progressive disclosure, the staged loading strategy of Agent Skills: the full `SKILL.md` body of a skill is not part of it and loads only when that skill is activated.